Bundles that the API can't change are a set of Claude Tag Bundles that can be edited only in claude.ai. A Bundle can hold credentials that let Claude work with outside services from Slack, and the Claude Tag API (beta, Claude Enterprise organizations only) lets your systems add those credentials and rotate their secrets. This set is the exception, and it includes the Bundle that an on-call setup attaches.